**Q: Getting 400 from the Claude Code routine `/fire` call. Token is fine. Why?**

On the experimental routine fire endpoint (`POST https://api.anthropic.com/v1/claude_code/routines/{routine_id}/fire`, which starts a run of a routine saved in Claude Code on the web), HTTP 400 `invalid_request_error` has three causes:

1. The `anthropic-version` header is missing or unsupported. Every version from `2023-06-01` on is accepted, such as `2026-10-21`.
2. The `text` field, the optional context passed along with the routine's saved prompt, exceeds 65,536 characters.
3. The routine is paused.

Token problems produce 401 instead. A request with the required headers looks like this:

```bash
curl -X POST https://api.anthropic.com/v1/claude_code/routines/$ROUTINE_ID/fire \
  -H "Authorization: Bearer $ROUTINE_TOKEN" \
  -H "anthropic-version: 2026-10-21" \
  -H "Content-Type: application/json" \
  -d '{"text": "Sentry alert SEN-4521 fired in prod."}'
```

If the header and text length are fine, check whether someone paused the routine.